Priya, a platform engineer, is preparing a setup guide for new hires. She wants to list everything that affects the moment Claude launches inside VS Code: its variables, its Python setup, its sign-in prompts and the executable that runs.

The Claude Code VS Code extension groups these as its startup settings, which control how the extension starts Claude Code. There are four:

- `claudeCode.environmentVariables` sets environment variables for chat panel sessions.
- `claudeCode.usePythonEnvironment` activates the workspace's Python environment when running Claude, and requires the Python extension.
- `claudeCode.disableLoginPrompt` skips authentication prompts, for third-party provider setups.
- `claudeCode.claudeProcessWrapper` names the executable used to launch the Claude process.

To change one, Priya's colleagues open VS Code's settings with `Cmd+,` (Mac) or `Ctrl+,` (Windows/Linux) and search for the setting's full name, including the `claudeCode.` prefix.